When a fabrication shop set up its tools, the operations manager decided that maintenance data would come from a scheduled spreadsheet export. Months later a new planner sees no live link to that system and assumes the setup was left half done.

In the Claude for Manufacturing plugin, the plant profile is the description of the plant written by the `onboarding` skill, and its `### Systems` section lists a system as, for example, `file` or `live`. When a system is listed there as `file`, the plugin's shared reply rules treat that as the plant's decision, recorded at onboarding. The system is not "waiting to be connected". The planner is looking at the arrangement the plant chose, and the skills work from that system's exports.